**Q: If we already have a routing for a part, is the claude-for-manufacturing geometry estimate just ignored?**

No. The `quote-build` skill uses the estimate in both situations. When no routing exists for that part and revision, `quote-build` derives hours from the geometry estimate. When a routing does exist, it cross-checks that routing against the estimate.

What makes both uses possible is the content. The geometry estimate describes the part as the plant would make it, read from the customer's drawing. It lists the stock, the datums, every feature together with the tolerance that drives it, the setups and the operation list.